To learn which specific error occurred when registering an OIDC issuer for workload identity federation, read the response body rather than only the HTTP status. The Claude API's Create Federation Issuer call (beta, `POST /v1/organizations/federation_issuers`) nests its own code three levels deep: under `error`, then `details`, then `error_code`. A client checking for the 403 code `sandbox_egress_restricted` therefore compares against `error.details.error_code`.